**Long-running worker, short-lived Idira SWA tokens. Do I need to rebuild the Anthropic client whenever spiffe-helper swaps the file?**

No rebuild is needed. Under Workload Identity Federation, the workload exchanges its JWT-SVID, the short-lived identity token from Idira Secure Workload Access (SWA), for an Anthropic access token. Each time the Anthropic SDK needs a new access token, it rereads the file named in `ANTHROPIC_IDENTITY_TOKEN_FILE`. spiffe-helper replaces that file before the JWT-SVID expires, so the next read picks up the current one.

The in-memory alternative behaves the same way. If you pass the SDK a token provider, meaning a function that fetches the JWT-SVID from the SWA Agent, the SDK calls that function each time it needs a new access token.